**Calling Bedrock from the gateway as an assumed IAM role**

Sometimes the Claude apps gateway has to reach Amazon Bedrock under an IAM role, possibly one that belongs to a different AWS account. Claude Code 2.1.281 made this possible: the gateway assumes the role through STS and then calls Bedrock as that role, and it can optionally use a separate session for each developer. The setting, placed on the gateway's Bedrock upstreams, is named `assume_role`.